Five is the number of findings that belong in the body of a search and AI visibility report, with the rest moved to an appendix. An example written for an invented company pairs each of its five ordered fixes with impact and time, such as "High impact · 10 minutes" for a robots.txt that blocks GPTBot and ClaudeBot. It also carries a one-line summary and a statement of what could not be checked. Claude gets this format from the seo-ai-visibility audit checklist in Anthropic's Small Business plugin.